Marcus, a new hire at a furniture retailer, opened a fresh Claude Cowork session and asked for a product description in the company's style. Claude did not write anything. It stopped, gave him a warning and waited for his reply.

That pause is built into the `/brand-voice:enforce-voice` command in Tribe AI's Brand Voice plugin. The command labels one check a "MANDATORY FIRST STEP": before loading guidelines or processing the content request, Claude must verify whether the user has a working folder selected for the session. When no folder is selected, the command has Claude stop, warn the user and wait for confirmation before continuing. Marcus had not selected a folder, so no enforcement work could start until he answered the warning.